A bookkeeper runs a balance check and notices that her client's Bitcoin wallet and exchange account were not validated. She wonders whether something broke. The `tres-asset-balance-validation` skill in the TRES Finance plugin for Claude Code skips those accounts by design.

The skill classifies each TRES wallet before comparing it with DeBank. A wallet is validated only if it meets three conditions: it has a `0x...` address, it is on an EVM platform, and it has `isExchange: false`. Three types are skipped. Exchange accounts are those with `isExchange: true`. Non-EVM wallets include Bitcoin, Tezos, Tron and others. Empty wallets are those with no asset balances. The skill attributes its EVM-only scope to a DeBank limitation, so her two accounts fall outside what it checks.